Not every unanticipated problem in a clinical trial is a medical event. A breach of confidentiality, a lost study drug or device, an informed consent error that affects a participant's rights or welfare, and a participant's complaint about research conduct that raises safety concerns can all qualify. So can a protocol deviation that raises participants' risk, one serious injury nobody anticipated, or several similar adverse events clustering in a way that suggests increased risk. These seven cases are the examples given by Anthropic's clinical-trial-protocol skill in the anthropics/healthcare GitHub repository.